A warehouse inventory agent on Claude Sonnet 5.5 checks stock through tools and writes short notes between calls. Its developer turned thinking off with `"between_tools"`, then added a `display` field in the hope of controlling how those notes appear. The Claude API now answers with a 400 `invalid_request_error` that follows this pattern:

```text
thinking.{type}.{field}: Extra inputs are not permitted
```

This error occurs when a request sends `display`, `budget_tokens` or `block_binding` alongside the thinking type `"disabled"` or `"between_tools"`. Here the stray `display` field is the cause. The fix is to send `type` alone:

```json
{"thinking": {"type": "between_tools"}}
```

With `"between_tools"` on Claude Sonnet 5.5, the notes between tool calls are progress updates, which arrive as `thinking` blocks with summary text. The agent should send those blocks back unchanged with the rest of the turn.